Controlling thinking manually with `budget_tokens` is how earlier Claude models work. That mode, called extended thinking, is deprecated on Claude Opus 4.6. The alternative on this model leaves the amount of thinking to Claude Opus 4.6, while the effort parameter lets a developer influence it. The name for this effort-steered mode is adaptive thinking.